**Which regex constructs should I avoid in a strict tool's `pattern`?**

*Porting validators to Claude API tools with `strict: true`; I'd like a list before I hit errors.*

There are two groups, and each has its own request-time error, where `...` stands for text that varies.

| Construct in `pattern` | Error | Fix |
| --- | --- | --- |
| Lookahead, lookbehind, or a syntax error | `Invalid regex in pattern field: ...` | Remove the lookahead or lookbehind; fix the syntax |
| A feature strict mode can't compile, such as a backreference, a word boundary, or a large `{n,m}` range | `Unsupported regex feature in pattern field: ...` | Simplify the pattern |

The second row gives examples, not a complete list. In the first row, note that lookaheads and lookbehinds are reported as "invalid" alongside ordinary syntax mistakes.